Thirty days is the example period that the Claude Academy course "Building with the Claude API" offers for a learner's API key, with the guideline that the period should cover the time needed to complete the course. The value is chosen in the Expires field of the Create key dialog in the Claude Console, if that field appears for the user's organization and role.